**I've been assuming every Claude image block declares a `media_type`, even when it's only a link. Is that right?**

No, the two source patterns differ on this. In a Claude API image block, the base64 source carries `media_type` beside `data`, with `"image/png"` as the value for a PNG file. The URL source pattern has just two fields, `type: "url"` and `url`, and includes no `media_type`.

```typescript
// base64 source: three fields
source: { type: "base64", media_type: "image/png", data: imageData }

// URL source: two fields
source: { type: "url", url: "https://example.com/image.png" }
```

Here `imageData` is the base64-encoded file content. When your TypeScript code switches a block from a link to inline bytes, add `media_type` along with `data`. Going the other way, the URL pattern leaves it out.